The maker of a storytelling app for iPad is filling in the App Store listing. The app chats with Claude Fable 5.2 directly from the device, and she needs to state accurately what Anthropic keeps from those chats.

Her app authenticates with App Attest, the keyless method for iOS and macOS apps that call the Claude API. Claude Fable 5.2 is a Covered Model, as is Claude Opus 5.6, and Covered Models require 30-day data retention. Whenever the app calls one, Anthropic retains the request and the response. The retained request includes the earlier messages that it contains, so previous turns of a story sent along with the new one are kept as well.

She should declare this retention in two places: the App Store privacy details and the app's privacy policy.